While testing a streaming sailing trip planner, a developer sees output stop right after Claude starts looking through its tool catalog. She suspects a dropped connection and begins writing reconnect logic.

The gap is expected with the Claude API's tool search tool, the server-side tool that finds tool definitions on demand. The stream pauses while the search runs. Results then arrive in a `content_block_start` event whose block is a `tool_search_tool_result`:

```sse
event: content_block_start
data: {"type": "content_block_start", "index": 2, "content_block": {"type": "tool_search_tool_result", "tool_use_id": "srvtoolu_xyz789", "content": {"type": "tool_search_tool_search_result", "tool_references": [{"type": "tool_reference", "tool_name": "get_weather"}]}}}
```

The block's `content` has type `tool_search_tool_search_result`, and its `tool_references` array names the tools that were found, in this case `get_weather`. After that event, Claude continues with the discovered tools. Her interface can show a "searching" indicator during the pause and clear it when the result block starts.